**Two old sessions from October 2026, both added to projects late. One shows under its project, the other under no project. What decides it?**

Compare the two project IDs first. In Claude usage and cost reports (beta, header `analytics-usage-cost-2026-08-24`), usage from before December 15, 2026 (UTC) that had no project when it occurred can be listed under the project that its session had when the data was last calculated. That happens only when the project's ID starts with `claude_proj_`.

With any other form of ID, such as the `chan_` ID of an upgraded project, the usage is in the rows with no project. Timing is the other factor: the listing reflects the session's project at the last calculation, which may differ from its project today.